**Poor video performance in a Windows Zoom Video SDK app**

If video performs poorly in an app built on the Zoom Video SDK for Windows, the Zoom plugin's `video-sdk/windows` skill suggests either of two changes. One is adopting the Canvas API for rendering. The other is shifting frame conversion work onto a worker thread. Both address the cause that the skill identifies, which is YUV conversion being done on the UI thread. The Zoom plugin is a partner-built plugin in the anthropics/knowledge-work-plugins repository.